**The session level reaches one helper but not the other**

Aiko, a data analyst, changes the level of her Claude Code session with `/effort`. One of her subagents follows the change. Another, defined with `model: haiku` while her main conversation runs on Opus, does not.

The difference is the model. Neither subagent has an `effort` field or parameter, and no other source applies: `CLAUDE_CODE_EFFORT_LEVEL` and `CLAUDE_CODE_SUBAGENT_EFFORT` are unset, no spawning subagent has an `effort`, and no level is set just for the turn. In that case, a subagent on the main conversation's model runs at the level picked in the session, such as with `/effort`, or set with the `--effort` flag. For a subagent on another model, that session level doesn't apply.

To choose the level of the Haiku subagent, Aiko sets the `effort` field in its definition. This fallback rule concerns subagents other than forks, forked skills, and teammates.